# Decision guide: model selection controls in Claude Code 1.0.77 to 1.0.112

Claude Code gained several model controls in August and September 2025. The right one depends on what you are trying to decide.

**You want Opus for planning and Sonnet for the rest.** Opus Plan Mode, introduced in 1.0.77 on August 14, 2025, was a setting inside `/model`. It ran Opus only in plan mode and Sonnet otherwise. One exception was recorded much later: version 2.1.361 (January 6, 2027) added a notice when `opusplan` plans with Sonnet, as it does in conversations past 200K tokens and where Opus isn't allowed.

**You want to control what an alias points to.** An alias is a short name that stands for a model. Version 1.0.88 (August 22, 2025) introduced `ANTHROPIC_DEFAULT_SONNET_MODEL` and `ANTHROPIC_DEFAULT_OPUS_MODEL` for controlling three aliases: `opusplan`, `opus` and `sonnet`.

**You run on Bedrock and rely on the default.** That same 1.0.88 release updated the default Sonnet model on Bedrock to Sonnet 4. The default changed again in 2.0.8 (October 4, 2025), to `global.anthropic.claude-sonnet-4-5-20250929-v1:0`.

**You type model names by hand.** From 1.0.111 (September 10, 2025), `/model` validated the names it was given.

**You want to see which model answered.** Version 1.0.112 (September 12, 2025) made transcript mode display the model that generated each assistant message, which showed where a session moved between Opus and Sonnet. The release also added `spinnerTipsEnabled`, an unrelated setting for disabling spinner tips.